Notes in a Fastmail account have five tools named for creating, reading, adding to, searching and deleting them: `create_note`, `read_note`, `add_to_note`, `search_notes` and `delete_note`. Two further tools, `list_identities` and `set_memo`, are available as well. All seven are part of the Fastmail MCP server, which is listed in the Claude marketplace and relies on MCP, the open standard that lets AI clients reach external data and tools.